Where the code runs decides how to authenticate when you onboard customers to Enterprise Frontier Safeguards (EFS) on Claude Platform through user profile and eligibility list calls. A developer making those calls from their own machine signs in with the CLI. When a workload makes the same calls, it presents a token scoped to `workspace:developer`, obtained through Workload Identity Federation.